Anthropic's Life Sciences AI Adoption Index, a self-assessment taken before first AI pilots, scores executive commitment in three steps. At Building foundation (1–2), AI is viewed as an IT or informatics project. At Growing capability (3–4), the C-suite is interested but R&D priorities compete. At Transformation ready (5–6), the CEO champions AI across drug development with a multi-year commitment. Budget and resources follows the same levels: project-based funding tied to individual studies, then an annual AI budget with a dedicated informatics team, then secured multi-year investment with AI embedded in portfolio planning.